**I'm fairly new to all this, and my team lead mentioned GitLab's AI features on the Claude Marketplace. What everyday jobs are they supposed to help with?**

GitLab's Claude Marketplace listing says the product gives AI assistance across the full SDLC, short for software development lifecycle, from planning through deployment. It names three concrete jobs. The first is turning work items into merge requests in minutes, so a tracked piece of work becomes a proposed code change. The second is inline code review at scale. The third is diagnosing and fixing failed pipelines. The listing groups these under the heading "Ship faster with quality." The "in minutes" timing is GitLab's own claim in that listing.